Unless a developer chooses otherwise, a faster Claude application may neither cost more per task nor score worse. Total cost per task must land at today's level or under it. Eval scores must match or beat the current ones, though ordinary noise between runs is allowed for. In the `/claude-api latency-optimize` workflow, these default limits are named "No extra cost" and "No drop".